Amara builds backend services at a patient-scheduling company and already has a developer key from an earlier API project. Rather than request a new login, she uses that key for terminal coding with Claude, reasoning that it reaches Anthropic all the same.

Her sessions fall outside the company's HIPAA configuration. Claude Code sessions that use a Claude Console API key or federation credentials aren't eligible, because they belong to a Claude Console organization, which has its own agreement and settings. The HIPAA configuration is a setting of the Claude Enterprise organization. Claude Code keeps working with her key but doesn't apply the configuration.

Amara should sign in with her Claude Enterprise account, with Claude Code connecting directly to the Claude API. Her administrator can use managed settings to block credentials set with `ANTHROPIC_API_KEY`.